**When did Claude Code first get a browser version, and who could use it at launch?**

Anthropic introduced Claude Code on the web on October 20, 2025. It was a way to delegate coding tasks to Claude directly from a browser. At launch it was in beta, released as a research preview, and it was open to users on the Pro and Max plans. Availability later widened: in an update dated September 23, 2026, Anthropic said the feature, renamed cloud sessions, had become generally available on more plans. The October 2025 release itself covered Pro and Max users.